A high school chemistry teacher named Devon has decided to move his lesson planning to Claude. His old assistant already knows his teaching style, and he asks a colleague what exactly he has to do to carry that knowledge across.

Anthropic's memory import for Claude has two steps.

1. Devon copies the prompt that Anthropic provides and pastes it into a chat with the AI provider he has been using. Any AI provider will do. The prompt is written to help him get all of his context in one chat.
2. He copies the results from that chat and pastes them into Claude's memory settings.

After the second step, Claude updates its memory and Devon is ready to go. The two pastes have different destinations: the prompt goes to the other provider, and the results go to Claude's memory settings.